**Enterprise TLS proxies and certificate trust in Claude Code**

Enterprise TLS proxies started working with Claude Code without extra setup in version 2.1.101, released on April 10, 2026. The cause was a new default: trust in the OS certificate authority (CA) store. Anyone who preferred to rely on the bundled CAs alone could set an environment variable:

```bash
export CLAUDE_CODE_CERT_STORE=bundled
```